**403 `insufficient_scope` from an MCP server in Claude Code**

A 403 `insufficient_scope` response to a tool call can make that call fail in Claude Code with a `needs additional permissions` message, which names the OAuth scope that the Model Context Protocol (MCP) server asks for. `/mcp` then shows the server as needing authentication. When `oauth.scopes` is set in the server's config, Claude Code requests that pinned list at authentication. Getting a scope that is missing from the list takes three steps:

1. Add the scope to `oauth.scopes`.
2. Restart Claude Code.
3. Run `/mcp` and authenticate the server again.